**`evaluation/docs_evaluation_dataset.json` in the Claude Cookbook RAG guide**

`evaluation/docs_evaluation_dataset.json` is the evaluation dataset for the Claude Cookbook's retrieval augmented generation (RAG) guide, published July 2, 2024. It holds 100 items with four fields each. `id` identifies the item and `question` is the query to ask. `correct_chunks` lists the documentation URLs, with section anchors, that retrieval should return. `correct_answer` is the ground truth answer. The guide loads the dataset in Python:

```python
import json

with open("evaluation/docs_evaluation_dataset.json") as f:
    eval_data = json.load(f)
```